**Q: Our launcher starts Claude Code with this line. Where do the files end up, and does it depend on which folder I `cd` into first?**

```bash
CLAUDE_CONFIG_DIR=/srv/tenant-a CLAUDE_CODE_PROJECT_DIR_NAME=work claude
```

The working directory makes no difference here. That launch sends the session's transcripts to `/srv/tenant-a/projects/work/` and its auto memory to `/srv/tenant-a/projects/work/memory/`.

Each variable supplies part of the path. `CLAUDE_CONFIG_DIR` moves storage from `~/.claude` to `/srv/tenant-a`. `CLAUDE_CODE_PROJECT_DIR_NAME` replaces the project folder name, which Claude Code would otherwise derive from the working directory path, with `work`. Naming the project directory this way needs Claude Code v2.1.234 or later, and both variables have to be set.